`science` is the product under which some Claude Science plugin use began counting for Claude Enterprise organizations, as reported on December 18, 2026. That use previously fell under `chat`, `cowork`, or `chat_cowork_unified`. The change applied to the Usage and Cost Analytics API and to the usage and cost reports of the Claude Enterprise Analytics API, and earlier usage didn't move. A product filter that lists any of the three older values should add `science`, which also covers the Claude Science app.